A seventh-grade math teacher needs the first practice problem to read identically in his plan and on the students' handout, numbered 1 on the handout.

The `k12-lesson-plan-creation` skill in anthropics/k12-teacher-skills solves this inside `lesson.json`, the file its documents are made from. Content that appears on more than one page is registered once in the `shared` block under a key the author chooses, such as `p1`. Each document then pulls it in, so the pages cannot drift apart:

```json
{"type": "from_shared", "key": "p1"}
```

Adding a label renders the pulled text as a numbered item on one line:

```json
{"type": "from_shared", "key": "p1", "label": "1"}
```

Within a single document, each key is pulled only once, so a reference table or word list sits in one section only. Content that appears on just one page needs no key and can be written inline.